**Status of the Tunnels API**

The Tunnels API, the part of the Claude API that works with MCP (Model Context Protocol) tunnels at `/v1/tunnels`, is in research preview. Two conditions come with that status. Requests require the header `anthropic-beta: mcp-tunnels-2026-06-22`, and the API may change without a deprecation period, so an integration cannot rely on a phase-out interval before something changes.